**Is a wildcard enough for allowed headers on our Claude for M365 gateway?**

*I've always put `*` in `Access-Control-Allow-Headers` and moved on. Our add-in manifest has `gateway_auth_header: authorization`. Am I covered?*

Not with that setting. Under the Fetch specification, the `*` wildcard does not cover the `Authorization` header. Because `gateway_auth_header: authorization` makes the Claude Office add-in send its gateway token in that header, you have to list it by name.

On the CORS preflight, which is the browser's `OPTIONS` request, the LLM gateway must return `Access-Control-Allow-Headers` listing the request headers that the add-in sends. For example:

```
Access-Control-Allow-Headers: x-api-key, authorization, content-type, anthropic-version
```